`anthropic.ErrorCodeEnforcedSpendLimitReached` in Go and `ErrorCode::EnforcedSpendLimitReached` in Rust represent `enforced_spend_limit_reached`, the Claude API error code for the monthly spend cap, in the latest versions of those SDKs. The values also serve for error events, the errors that the API sends after a stream has started. Go code compares the value with what `ErrorCode()` returns, and Rust code compares it with what `error_code()` returns.